# Reference card: tool names and server names in the MCP connector

Requests and responses that use the Claude Messages API's MCP connector (beta) keep a tool's name and its server's name in separate fields. The field that holds the server's name is spelled differently depending on where it appears.

| Where | Tool field | Server field |
| --- | --- | --- |
| `mcp_tool_use` response block | `name` | `server_name` |
| `mcp_tool_listing` response block | `name` in each `tools` entry | `mcp_server_name` |
| `mcp_toolset` in the request | `name` in each pinned `tools` entry | `mcp_server_name` |

**`mcp_tool_use`** appears when Claude calls a tool. Besides the two names, it has an `id` such as `mcptoolu_014Q35RayjACSWkSj4X2yov1` and an `input` object.

**`mcp_tool_listing`** appears at the start of a response under `mcp-client-2026-09-15` or `mcp-client-2026-11-21`, once for every server that the API asked for tools while producing that response. Its entries also have `description` and `input_schema`.

**A pinned `mcp_toolset`** takes those same entries in its `tools` field, under the same two headers:

```json
{
  "type": "mcp_toolset",
  "mcp_server_name": "example-mcp",
  "tools": [
    {
      "name": "echo",
      "description": "Returns the text it receives.",
      "input_schema": {
        "type": "object",
        "properties": { "text": { "type": "string" } },
        "required": ["text"]
      }
    }
  ]
}
```

The entry says `echo` alone. A pinned `name` is the one the MCP server lists, and `example-mcp` isn't part of it. Once these entries are present, the API skips asking that server for its tools, treats the entries as the whole toolset with `default_config` and `configs` applied, and returns no listing block for it.